A thesis advisor learns that an automated attempt proved a useful theorem and then moved on to a more ambitious one. She fears the first result will vanish if the ambitious one fails.

It stays. In the math-proof plugin's siege skill (`/math-proof:siege`), moving to a more significant statement is called raising the goal. When the judge sub-agent raises it, the proved goal and its `[AUDIT]` lines, which record that verify queries checked the proof, are not retracted. They stay in force as ordinary ledger entries, and that result is what the final document presents if the raised goal is not reached.

One case differs. If a verify query finds a gap in the earlier goal's proof, the judge must retract its PROVED `[GOAL]` line and decide afresh which statement is the goal. Returning to the earlier one means writing it as the newest OPEN `[GOAL]` line.